Whether the prompt cache was hit and whether two requests differ structurally are separate questions on the Claude API. The count in `usage.cache_read_input_tokens` speaks to the first. The second is answered by a comparison of consecutive requests whose result does not depend on the cache outcome, so the two signals should be combined. That structural comparison is cache diagnostics, and it is returned in the response's `diagnostics` field.